**Choosing a model for a Managed Agents agent on Amazon Bedrock**

An inference profile ID, such as `us.anthropic.claude-sonnet-5-5`, is what identifies the model of a Managed Agents agent on Amazon Bedrock. In the Anthropic Terraform provider, that ID goes in the required `id` string. Beside it you may add `effort`, and nothing else is configurable, because `inference_geo` and `speed` can only be read. These four attributes make up the `model` block of the `anthropic_beta_bedrock_agent` resource.

```terraform
model = {
  id = "us.anthropic.claude-sonnet-5-5"
}
```